**I assumed that listing memory stores on Amazon Bedrock shows only the ones I made, but I'm seeing others. Is that a bug?**

That is the default behavior. The beta List Memory Stores (Amazon Bedrock) endpoint of the Claude API has an optional boolean query parameter, `created_by_me`, and it defaults to false, so the list isn't narrowed to your own stores unless you ask. Set it to true and the endpoint returns only the memory stores that the caller created:

```
GET /anthropic/v1/memory_stores?created_by_me=true
```

If the results span several pages, include `created_by_me=true` on every request. The `page` cursor doesn't remember filters.